The status report for a satellite imagery company's analyst assistant says "done" next to the Anthropic program that the company applied for. The developer who wrote it saw the word **Approved** and closed the ticket, yet nothing about the team's Claude workspaces has been configured.

The ticket should be reopened. Approval for Enterprise Frontier Safeguards (EFS), which is in beta, makes a company eligible and goes no further. EFS stays off until the company has done two more things:

1. Accepted the terms.
2. Set up a workspace.

When the application's page in the Verification Portal (Anthropic's site for applying to programs) shows **Approved** with **Finish setup**, the remaining work starts there. On Claude Platform, the company can't undo accepting the terms on its own, so it should first learn what getting access changes for its linked organizations.